Public market multiples shift, so the comparable company figures on a model's valuation sheet go out of date. Instead of re-entering them by hand, a user can ask Claude to pull the latest comps for the sector, such as healthcare SaaS, and update that sheet. This refresh depends on first connecting S&P Capital IQ or Daloopa to Claude.